**`close_tab` and `BrowserCloseTabInput`**

`close_tab` is a tool in the browser toolset of the Claude Messages API. It closes the tab with a given ID. The tool's input type, `BrowserCloseTabInput`, has a single field: `tab_id`, a string that names the tab to close. Unlike the `tab_id` of the `double_click` tool, this one is not marked optional. The value shown here is a placeholder.

```json
{
  "tab_id": "..."
}
```